# Worked example: giving a Claude Code plugin's MCP server its Node.js packages

A Claude Code plugin identified as `my-plugin@my-marketplace` bundles a Node.js MCP server that depends on npm packages.

**Step 1: check whether you need to act.** When a plugin is installed from a marketplace, Claude Code installs eligible Node.js package dependencies automatically as it caches the plugin. The remaining steps are for a plugin that has to install them itself.

**Step 2: add a hook.** Save this `SessionStart` hook as `hooks/hooks.json`. It installs `node_modules` into `${CLAUDE_PLUGIN_DATA}`, the plugin's directory that survives updates, on the first run and again once an update changes `package.json`:

```json
{
  "hooks": {
    "SessionStart": [
      {
        "hooks": [
          {
            "type": "command",
            "command": "diff -q \"${CLAUDE_PLUGIN_ROOT}/package.json\" \"${CLAUDE_PLUGIN_DATA}/package.json\" >/dev/null 2>&1 || (cd \"${CLAUDE_PLUGIN_DATA}\" && cp \"${CLAUDE_PLUGIN_ROOT}/package.json\" . && npm install) || rm -f \"${CLAUDE_PLUGIN_DATA}/package.json\""
          }
        ]
      }
    ]
  }
}
```

**Step 3: find the result.** After the first session, `~/.claude/plugins/data/<id>/node_modules` exists. To work out `<id>`, take the plugin identifier and turn each character that isn't a letter, a digit, `_`, or `-` into `-`. The `@` is replaced here, giving `my-plugin-my-marketplace`, so the packages are in `~/.claude/plugins/data/my-plugin-my-marketplace/node_modules`.

**Step 4: point the server at them.** Set `NODE_PATH` in the server's `env`, shown here in `.claude-plugin/plugin.json`:

```json
{
  "name": "my-plugin",
  "mcpServers": {
    "my-server": {
      "command": "node",
      "args": ["${CLAUDE_PLUGIN_ROOT}/server.js"],
      "env": { "NODE_PATH": "${CLAUDE_PLUGIN_DATA}/node_modules" }
    }
  }
}
```